"— not available (Schwab doesn't report account beneficiaries)" is the marker that Anthropic's Claude for Financial Advisors plugin tells Claude to put in every beneficiary field when it reads Schwab, a custodian. The plugin's Schwab read rules state that Schwab reports no account beneficiaries. They add a warning about names found on money-movement instructions: such a name is the payee of that instruction and is never an account's beneficiary.